`start`, the default entry skill of the Zoom plugin for Claude in the anthropics/knowledge-work-plugins repository, contains four operating rules. The first reads "Prefer one clear recommendation over a product catalog dump." The second reads "Ask a short clarifier only when the route is genuinely ambiguous." A clarifier here is a clarifying question to the user, and the route is the choice of which plugin skill should handle the Zoom request.